The response `"Outbound web identity federation is disabled for your account"` tells you that an AWS account skipped a one-time step before calling Claude Platform on AWS, the Anthropic-operated way to use Claude through AWS. Until that step is done, all requests get this same answer, and no setup error is seen more often. Outbound web identity federation is a capability of AWS STS that starts disabled on every account. The platform's gateway needs it because it calls `sts:GetWebIdentityToken` server-side to mint the JWT it forwards to Anthropic.